**Viewing a meeting's assets over Zoom MCP**

To retrieve the assets linked to a Zoom meeting through Zoom's hosted MCP server, Claude needs two things: an OAuth token carrying the scope `meeting:read:assets`, and an identifier for the meeting, passed in the mandatory `meetingId` parameter. In the `zoom-mcp` skill of the Zoom plugin (Anthropic's knowledge-work-plugins repository), the tool that takes this input under this scope is `get_meeting_assets`.

```text
get_meeting_assets  meetingId: "MEETING_ID_OR_UUID"
```